Before a long commute, Nadia wants to hand a refactoring job to Claude so it runs somewhere other than her laptop, then follow it from her phone. Her team's Claude Enterprise organization has accepted Anthropic's Business Associate Agreement (BAA), and she checks whether this workflow stays inside it.

It doesn't. Claude Code cloud sessions are not covered under the BAA, whether they start from Claude Code on the web, from Claude Desktop, or with this command:

```
claude --cloud
```

Claude Code in the Claude mobile app is not covered either, nor are four betas: Claude Code Review, Claude Code Security, Claude Code Computer Use and Claude Code Remote Control. For covered work, Nadia uses Claude Code in the terminal (via Claude Enterprise sign-in) or the Code tab of Claude Desktop, with the HIPAA configuration applied or with zero data retention (ZDR) enabled for qualified accounts.